**Is the Claude Developer Platform only for calling the model, or does it help with testing a support agent too?**

It covers testing as well. Anthropic describes the Claude Developer Platform as "One platform to build, test, and iterate on your AI deployment." For developers building customer support agents, Anthropic's customer support solutions page points to three resources, each with its own purpose. Pre-built cookbooks and guides are there for building faster. The Workbench is the tool for improving and evaluating prompts, which is the piece most relevant to your testing question. Prompt caching is offered as the way to optimize for intelligence and cost.